# Briefing: how four daily Claude Analytics endpoints deliver their results

Four of the Claude API's organization Analytics endpoints each report on a given day, but they do not all deliver results the same way. Anyone writing a client for them needs to know which responses are paginated.

**Chat projects.** Get Chat Project Usage, at GET `/v1/organizations/analytics/apps/chat/projects`, reports activity project by project. Pagination is cursor-based.

**Connectors.** GET `/v1/organizations/analytics/connectors` is the Get Connector Usage endpoint. It reports a day's usage for each connector and also paginates with cursors.

**Plugins.** Get Plugin Usage reports both installs and invocations for each plugin on the day in question, with pagination. The request is GET `/v1/organizations/analytics/plugins`.

**Artifacts.** Get Artifact Activity, at GET `/v1/organizations/analytics/artifacts`, reports artifact creation for the day broken out by MIME type, the label for a content format. Its `AnalyticsArtifactActivity` object describes one (`artifact_type`, `is_shared`) bucket. The canonical MIME type has 8 values, including `other`, and is crossed with shared versus private, so the response is the full set of non-empty buckets and not a ranked or paginated list. Claude Code and Cowork artifacts report under `text/html` and are counted from 2026-08-17 onward; earlier days contain claude.ai chat artifacts only.

A client should expect to page through project, connector and plugin results, and to receive the artifact buckets as a complete set. Comparisons of artifact activity that span 2026-08-17 cover different products before and after that date.